**The `env` of a lockfile-pinned plugin server**

A server's `env` has a list of names it must not contain when a plugin for the Claude plugin directory pins that server's packages with a lockfile. Leave out `PATH`, and leave out every variable whose name starts with `NODE_`, `NPM_CONFIG_`, `BUN_`, `UV_`, or `PYTHON`. The rule is the same for both lockfile forms: npm, which uses `npx` with `package-lock.json`, and Python, which uses `uv run` with `uv.lock`. These forms are for organizations with Verified status, whose plugins can run packages from npm or PyPI.